**Q: I've paired successfully with my bot in the Claude Code Discord plugin. My understanding is that the default policy isn't meant to stay on and I should change it. True?**

True. The plugin's default access policy is `pairing`, in which the bot answers a DM with a pairing code, and its purpose is to capture IDs. Once you're in, the recommended step is to switch the policy to `allowlist`, so that strangers who DM the bot don't get pairing-code replies. You can ask Claude to make the change for you, or run the command directly in your Claude Code session:

```
/discord:access policy allowlist
```